Problems with the PIN used for session sharing in the Zoom Cobrowse SDK show up under four codes. Code 1006 maps to SESSION_JOIN_PIN_NOT_FOUND and code 1008 to SESSION_PIN_INVALID_FORMAT. The two codes whose names mention starting a session are 1009, SESSION_START_PIN_REQUIRED, and 1010, SESSION_START_PIN_CONFLICT. This list of PIN errors is the one given by the zoom-cobrowse-sdk skill, a reference skill in the Zoom plugin for Claude.